`IZoomVideoSDKDelegate` is the callback interface of the Zoom Video SDK on Windows, and a class deriving from it must implement all the required callbacks. The Zoom plugin's `ScreenShareManager` example meets this by giving the callbacks it does not use empty bodies, and it notes that further required ones are omitted for brevity.

```cpp
void onSessionJoin() override {}
void onError(ZoomVideoSDKErrors errorCode) override {}
void onUserJoin(IZoomVideoSDKUserHelper*, IVideoSDKVector<IZoomVideoSDKUser*>*) override {}
void onUserLeave(IZoomVideoSDKUserHelper*, IVideoSDKVector<IZoomVideoSDKUser*>*) override {}
// ... implement all other required callbacks as empty
```